**325 seconds: where the number comes from in Claude Managed Agents**

The figure of 325 seconds is what a custom tool gets when one of two helpers serves it, namely the session tool runner or `EnvironmentWorker`. It applies in sessions with async tools too. A twenty-minute data export would exceed it, and would also exceed the roughly 5 minutes allowed for `bash`. Work of that length fits a custom tool that your code answers directly, using neither helper, because Claude Managed Agents sets no time limit on such a call.